# Memo: scoping a move to self-hosted Claude Managed Agents

**To:** Engineering lead
**Re:** What the migration from hosted Claude Managed Agents involves

Access comes first. Self-hosted Claude Managed Agents is requested through our Anthropic account team, so that conversation should start before any engineering time is booked.

**What we keep.** The self-hosted server uses the same routes, event stream, and error format as the hosted service, so our SDK works against either one. We also keep the workers behind the self-hosted sandboxes that we run with the hosted service today. They won't switch over by themselves: each has to be reconfigured to point at our server.

**What we rebuild.** The server has a database of its own and starts empty. There is no import for resources or for past sessions. The plan needs time for these tasks:

1. Create our agents, skills, vault credentials, and memory stores again on the server.
2. Replace the old IDs in our client with the new ones.
3. Tell the team where to look. Resources on our server don't show up in the Claude Console, and we view them in the console on the server.

**What we review.** A working SDK doesn't mean identical behavior. The application has to be checked against four groups of differences: features that only the self-hosted server has, hosted features that it lacks, features that act differently, and features that need a server setting first. Our choice of inference provider belongs in the same review, since features such as web tools and fast mode depend on it.